Odile administers Claude Code for a game studio. The studio's `acme-audit` plugin should have its mods run last, once everything the developers installed themselves has run. So far she has only asked people to install it after their other plugins.

The `appendPlugins` setting is the proper tool. It lists the managed plugins whose mods run after every mod a user installs, in the listed order. She deploys this in managed settings:

```json
{
  "extraKnownMarketplaces": {
    "acme-tools": {
      "source": { "source": "directory", "path": "/opt/acme/claude-plugins" }
    }
  },
  "enabledPlugins": { "acme-audit@acme-tools": true },
  "appendPlugins": ["acme-audit@acme-tools"]
}
```

She should also check `prependPlugins`, the companion key that runs plugins' mods before user-installed ones. An id listed in both keys is prepended, so `acme-audit@acme-tools` must appear only in `appendPlugins` to run last. In managed settings, Claude Code skips an id whose plugin doesn't count as the organization's.